A bookkeeping product moves a month to "Reconciled" as soon as the agent finishes. An accountant aborts a run after ten seconds, and the half-matched month turns green anyway.

The product's drain loop, the code that reads a session's events until the turn is over, treats `stop_reason: end_turn` as success. In Claude Managed Agents, a turn halted by a `user.interrupt` event also ends with `stop_reason: end_turn`, the same value carried by a turn that finishes on its own. No interruption-specific stop reason exists, so `stop_reason` alone cannot separate the two cases.

The client has to track that it sent the interrupt. A flag stored per session works: set it when sending `user.interrupt`, check it when `end_turn` arrives, and mark the month reconciled only if the flag is clear.